Claude for Manufacturing skills find a live dashboard by checking the `## Dashboards` line on the Open work page first, then using the `Artifact` action `list` and matching the exact title. On the first run they create the dashboard with an `Artifact` publish that passes the HTML file, the fixed `title` and:

```
capabilities: {db: {}}
```

They save the returned URL to the `## Dashboards` line and then `open` the dashboard, so the person sees it rather than the Open work page.